# How to fetch one memory through the Claude API on Amazon Bedrock

A memory store holds memories, and the beta Retrieve a Memory endpoint of the Claude API on Amazon Bedrock returns one of them. The route is `GET /anthropic/v1/memory_stores/{memory_store_id}/memories/{memory_id}`.

**1. Collect the two IDs.** Both go into the URL as string path parameters. `memory_store_id` names the store that holds the memory and looks like `memstore_...`. `memory_id` names the memory that you want back and looks like `mem_...`. Put them in the shell variables `MEMORY_STORE_ID` and `MEMORY_ID`.

**2. Set your AWS values.** The call below authenticates with AWS SigV4 credentials, so it reads `AWS_REGION`, `AWS_ACCESS_KEY_ID`, `AWS_SECRET_ACCESS_KEY` and `AWS_SESSION_TOKEN` from the environment. The region appears twice: once in the hostname and once in the signing string.

**3. Choose the headers.** The endpoint accepts two optional headers. `anthropic-version` is a string, and `anthropic-beta` is an array of `AnthropicBeta` values. The request here sends `2026-10-21` for the first and `managed-agents-2026-04-01` for the second.

**4. Send the request.**

```bash
curl https://bedrock.$AWS_REGION.amazonaws.com/anthropic/v1/memory_stores/$MEMORY_STORE_ID/memories/$MEMORY_ID \
    -H 'anthropic-version: 2026-10-21' \
    -H 'anthropic-beta: managed-agents-2026-04-01' \
    --aws-sigv4 "aws:amz:$AWS_REGION:bedrock" \
    --user "$AWS_ACCESS_KEY_ID:$AWS_SECRET_ACCESS_KEY" \
    -H "x-amz-security-token: $AWS_SESSION_TOKEN"
```

Here `--aws-sigv4` takes the string `aws:amz:$AWS_REGION:bedrock`, `--user` carries the access key ID and the secret key joined by a colon, and the session token travels in the `x-amz-security-token` header. A 200 response holds the single memory that the two IDs identify.